Midway through revising a manuscript, a novelist on Claude's Ultra plan used up the share of her week that Claude Fable 5.1 may take, and she assumed she had to stop working. She has two ways to continue. She can stay on Fable 5.1 by using usage credits, which pay for usage beyond what a plan includes. Alternatively, she can switch to another Claude model outside the Fable family and keep working within her plan's usage limits.

The limit she hit is 50% of the weekly usage limits, spent on Fable models (Fable 5.2, Fable 5.1, and Fable 5). The same two choices apply on Max plans, premium seats on Team plans, and premium seats on seat-based Enterprise plans.